**Is Claude's "here's what I'll do next" note tacked onto the end of the reasoning block?**

*I planned to split the reasoning string to extract it.*

No splitting is needed. On supported models such as Claude Fable 5.2, that note is a progress update (beta), and it is a separate `thinking` block with its own signature. The order is: any reasoning block, then the update, then the `tool_use` or `server_tool_use` block that the update introduces.

```json
[
  {"type": "thinking", "thinking": "", "signature": "EqMBCkYICxIM..."},
  {"type": "thinking", "thinking": "Tokens in auth.py last an hour. Checking whether session.py refreshes them.", "signature": "Es8CCkYICxIM..."},
  {"type": "tool_use", "id": "toolu_01A09q90qw90lq917835lq9", "name": "read_file", "input": {"path": "session.py"}}
]
```

In this `content` array, the second block is the update, and it sits directly before the `read_file` call.